**Q: I've been typing `client.batches` and getting nowhere. Where does the Anthropic TypeScript SDK keep message batches, and how do I start one and look it up afterwards?**

Message batches are nested one level down, under `client.messages.batches`. Start a batch with `create`, fetch one by its ID with `retrieve`, and see your batches with `list`:

```
client.messages.batches.create({ ...params }) -> MessageBatch
// POST /v1/messages/batches
client.messages.batches.retrieve(messageBatchID, { ...params }) -> MessageBatch
// GET /v1/messages/batches/{message_batch_id}
client.messages.batches.list({ ...params }) -> MessageBatchesPage
// GET /v1/messages/batches
```

`create` and `retrieve` each give you a single `MessageBatch`, while `list` gives you a `MessageBatchesPage`. Of these three, only `retrieve` takes the batch ID as its first argument. The other two take just the parameters object.